**Q: Isn't Claude Design only usable at claude.ai/design? And which plans include it?**

It isn't limited to that address. According to Anthropic product designer Nate Parrott's article dated July 24, 2026, Claude Design works inside any conversation with Claude, including Claude Code and the Artifacts tab. It is in beta on paid plans, which the article lists as Claude Pro, Max, Ultra, Team, and Enterprise. For people who already work at claude.ai/design, Parrott says nothing changes. Claude Design is the tool for producing visual work with Claude, such as prototypes, slide decks, landing pages and animations.